**Q: On older Claude models I set `budget_tokens` to control reasoning. Is that how thinking works on Claude Mythos 5.2 too?**

What you remember is extended thinking, the manual `budget_tokens` mode found on earlier models. Claude Mythos 5.2 uses adaptive thinking, and on this model it is always on. With adaptive thinking, the model itself decides how much to think, and the effort parameter steers that decision. On the Claude API, effort defaults to `high` for Claude Mythos 5.2, so that is the level you get when you leave the parameter unset. To influence how much reasoning Mythos 5.2 does, effort is the control to reach for. The model itself requires verification through Anthropic's programs.